**Forum answer: "How many requests does it take to read one claude.ai chat?"**

> Our Claude Enterprise organization has a Compliance Access Key with `read:compliance_user_data`. I have a chat ID. Do I fetch the chat's details and its messages separately, and do I need a paging loop?

A single request covers both. Get chat messages, the Compliance API endpoint at `GET /v1/compliance/apps/chats/{chat_id}/messages`, returns the chat's metadata (`name`, `model`, `user` and so on) beside a `chat_messages` array sorted by `created_at`. If you send no `limit`, that array holds every message.

Paging is there for very long chats. The parameters are `limit`, `after_id` and `before_id`, and the response closes with `has_more`, `first_id` and `last_id`. Those two cursors are encoded strings, for instance `eyJtc2dfdXVpZCI6ICIwZjcwYjA2Ni0uLi4ifQ==`. They look nothing like the `claude_chat_msg_...` IDs on the messages, so copy them from the response.

When only a slice of the history interests you, bound it by time. Both `created_at` and `updated_at` take the suffixes `gt`, `gte`, `lt` and `lte`, and `order` takes `asc` or `desc`. This request asks for messages created after 10 April 2026 began, 25 at a time:

```bash
curl --fail-with-body -sS -G \
  "https://api.anthropic.com/v1/compliance/apps/chats/claude_chat_01H5CWunD7RpVJ5bHa8RCkja/messages" \
  -H "x-api-key: $ANTHROPIC_COMPLIANCE_ACCESS_KEY" \
  -H "anthropic-version: 2026-10-21" \
  --data-urlencode "created_at.gt=2026-04-10T00:00:00Z" \
  --data-urlencode "order=asc" \
  --data-urlencode "limit=25"
```

Pick the boundary with the meaning of `created_at` in mind, because it depends on the role. A user message carries the time it was sent. An assistant message carries the time Claude finished generating it, so a reply begun just before midnight and completed just after has the later date.

The call needs a Compliance Access Key (`sk-ant-api01-...`). An Admin API key (`sk-ant-admin01-...`) gets 403 Forbidden.